Can a Claude Managed Agents toolset be enabled and given a permission policy in the same place? It can. The value `{ "enabled": true, "permission_policy": { "type": "auto" } }` states both choices in one object, and that object is the `default_config` of the agent's `agent_toolset_20260401` entry (beta header `managed-agents-2026-04-01`). Choosing `auto` means that some tool calls may wait for an approval. Approving all of them with `allow` is never appropriate, and a run without a person watching should respond `deny`.